A property-management tool uses Claude Fable 5.2 to classify tenant requests. Overnight runs were cheap, but after a manager began confirming items by hand, with gaps of about six minutes, the cost per session jumped.

Those gaps outlast the 5-minute prompt cache, so the prefix is written again. Anthropic's 20-issue triage test on Claude Fable 5.2, at `high` effort and list prices, gives mean session costs for the 5-minute cache, the 1-hour cache, and the 5-minute cache with keep-alive requests (`max_tokens: 0` on the unchanged prefix every 4 minutes):

- No pauses: $2.18, $2.66, $2.23
- 10% of turns paused: $4.16, $2.82, $2.29
- Every turn paused 6 minutes: $20.36, $2.61, $2.50

The plain 5-minute cache won only without pauses. It suits the overnight run, while keep-alive requests suit the sessions that the manager reviews.